The company hackathon is over, and Ibrahim has several temporary team areas to close in the Anthropic organization. In his Rust teardown script he reaches for a `delete` call, as he did for invites, but autocomplete does not offer one.

That is because the Anthropic Rust SDK archives organization workspaces rather than deleting them. The beta resource `client.beta().organization().workspaces()` provides `create`, `retrieve`, `update`, `list` and `archive`, and it has no `delete` method. To retire a workspace, Ibrahim calls `archive(WorkspaceArchiveParams)`, which sends `POST /v1/organizations/workspaces/{workspace_id}/archive`. Awaiting the call returns a `BetaWorkspace`.

```rust
// params: WorkspaceArchiveParams
client.beta().organization().workspaces().archive(params).await
```

His script can find the hackathon workspaces with `list(WorkspaceListParams)`, which returns `Page<BetaWorkspace>`, and then archive each one.